**Q: We run three projects in the Console org linked to our Claude Team plan. How do I stop one experimental agent from spending too much of the included API credits?**

Put the experimental project in its own workspace within the Claude Console organization, then set a spend limit on that workspace. That limit caps what the project can spend.

You need this step because the credits from a Max, Ultra, or Team plan form one shared balance. Everything the linked organization uses across the covered products (the Claude API, Claude Managed Agents, the Claude Agent SDK, and the playground) draws on it, so your three projects all spend from the same pool.